Verification of a Google Workspace SSO/SCIM email mismatch fix, on Claude Enterprise plans and Console organizations using SCIM provisioning, begins with a sample of provisioned people: their email in the provisioning log should match the format that single sign-on (SSO) sends. An affected person then clears browser cookies for claude.ai and logs in via SSO, which should take them directly into the organization's workspace with no error. If emails have updated in SCIM but the person still can't log in, the admin checks for rogue free organizations or ghost accounts, meaning wrong-email seats.